**The agent saves, but the session will not start**

A code migration assistant runs in a cloud environment with `limited` networking and `allowed_hosts` set to `["example.com"]`. Its developer permits fetching from `docs.example.com`, then gets a 400 error when creating a session.

In Claude Managed Agents (beta header `managed-agents-2026-04-01`), session create and update in such an environment check an enabled web tool's `allowed_domains`, the only hosts `web_search` or `web_fetch` can reach, against the environment's `allowed_hosts`. An entry outside `allowed_hosts` fails the request.

Matching differs between the lists. A tool entry covers its subdomains, while an `allowed_hosts` entry matches one exact host unless it starts with `*.`. The developer can add `docs.example.com` or `*.example.com` to `allowed_hosts`, or drop the entry from `allowed_domains`. Self-hosted environments and `unrestricted` networking do not limit these tools.